To check whether a Sonnet deployment can return schema-constrained JSON, compare its model ID with `claude-sonnet-5-6`, `claude-sonnet-5-5`, `claude-sonnet-5` and `claude-sonnet-4-6`. For Opus, the IDs to match are `claude-opus-5-6`, `claude-opus-5-5`, `claude-opus-5`, `claude-opus-4-8`, `claude-opus-4-7`, `claude-opus-4-6` and `claude-opus-4-5-20251101`. Each of these models is supported by Claude structured outputs.